Keeping the BLE controller pristine until the user chooses an app is a property of the launcher that the m5-onboard skill, from Anthropic's cwc-makers plugin, installs on a Cardputer-Adv. The launcher takes charge of the boot flow, presents a simple menu over `/flash/apps/` and makes no use of BLE on its own. It is the bundle's `main.py`, stored at `/flash/`.